**Q: For cache diagnostics on the Claude API, passing `diagnostics.previous_message_id` is all I need, right?**

No, there is a second requirement. You do pass `diagnostics.previous_message_id` on the Messages request, but Anthropic announced cache diagnostics on May 13, 2026 as a public beta, so the request must also send the `cache-diagnosis-2026-04-07` header. Note the spelling of the header: it says "diagnosis", while the request field says "diagnostics". With both in place, the Claude API can report why a request missed the prompt cache, meaning where the prompt diverged from the previous turn.